Priya, a platform engineer at a game studio, has just created an app named "Claude" in OneLogin from "SAML Custom Connector (Advanced)". Now she faces several empty boxes and wants to know which ones Claude needs and what to paste in.

For OneLogin single sign-on (SSO) with Claude, she opens the app's **Configuration** tab and enters three values taken from the WorkOS setup flow in her Claude organization's settings:

- **Audience (EntityID)**
- **ACS (Consumer) URL**
- **ACS URL Validator**

The validator accepts either a regex or an exact match of the ACS URL, so Priya doesn't have to write a pattern and can use the exact match. Keeping the WorkOS flow open beside the OneLogin Admin portal makes the copying simple. The same three fields apply to Team plans, Enterprise plans and Console organizations with a parent organization.